**Keeping the browser host's disk out of Claude's view**

Network restrictions won't stop an agent from reading files on the machine where its browser runs, because a `file:` URL gets past egress rules. The remedy belongs in your driver, the code behind Claude's beta browser toolset in the Python or TypeScript SDK. Decide which schemes it should open, in most cases just `http` and `https`, and turn down the rest, including `file:`, `data:` and `view-source:`. The SDK leaves schemes unchecked and will not do this for you.